`class TruncatedToolInput extends Error {}` is application code, written to mark deliberate stops in a streaming beta tool-runner loop built on the Claude TypeScript SDK. It is thrown in two situations: a tool input that was cut off, and the stop reason `schema_enforcement_failed`. The surrounding `catch` recognizes the class and rethrows it, so these stops never lead to the turn being re-issued.

```typescript
class TruncatedToolInput extends Error {}

// in the per-turn checks
throw new TruncatedToolInput(`tool input cut off by ${message.stop_reason}`);

// in the catch block
if (err instanceof TruncatedToolInput) throw err;
```